Once a Claude Managed Agents tool call evaluates to `ask`, the decision belongs to the client application. It can put the question to a person or settle it with a rule the developer has written, and if it is running unattended it should deny. That logic lives in a developer-written function, called `approve()` in this pattern, whose answer becomes the `result` of the `user.tool_confirmation` event. In TypeScript the mapping is one expression:

```ts
const result = (await approve(event)) ? 'allow' : 'deny'
```